Luis maintains a headless build server with no OS keychain. He signs in to OAuth-protected MCP servers from the command line there and assumed that the background process holding his connections kept credentials in a vault of its own.

It has no separate store. `mcpdod`, the daemon behind the MCP Inspector v2 `mcpdo` command, writes OAuth state and secrets through the same `oauth.json` file and secret store as the other Inspector clients. The Inspector's secret storage rules apply to it unchanged: secrets go to the OS keychain when one exists, and otherwise fall back automatically to a file that is plaintext unless you supply a key.

On Luis's server, mcpdo uses the shared `secrets.json` file, unless `MCP_INSPECTOR_SECRET_STORE=memory` is set explicitly. The daemon inherits `MCP_INSPECTOR_SECRET_KEY` from the shell that spawned it and keeps that value for its whole lifetime, even if he changes it later.